**Will Zoom notify my chatbot when it gets added to or removed from an account? I'd guess there's an event for each.**

Your guess is correct. According to the Team Chat skill in the partner-built Zoom plugin, which lives in Anthropic's knowledge-work-plugins repository, the Zoom Chatbot API has a webhook event for each end. `bot_installed` is sent when the bot is added to an account, and the skill suggests using it to initialize bot state. `app_deauthorized` is sent when the bot is removed, and its listed use is cleanup. The two names don't share a prefix: installation begins with `bot_`, and removal begins with `app_`.